Filling out 3-statement templates, auditing spreadsheets, comparing companies, building discounted cash flow valuations, completing leveraged buyout templates and writing .xlsx files to disk are each handled by a separate skill in one Claude plugin. In that order, the skills are `3-statement-model`, `audit-xls`, `comps-analysis`, `dcf-model`, `lbo-model` and `xlsx-author`. Together with a component called `model-builder`, they make up the Model Builder plugin in the Claude marketplace.